**Reference: The 24 Tools of the Graphify Plugin for Claude**

The Claude Marketplace listing for Graphify names 24 tools. It gives the names without individual descriptions, so this reference sorts them by naming pattern.

**Fourteen names carry the `graphify_` prefix:**

- `graphify_callees`
- `graphify_callers`
- `graphify_expand`
- `graphify_file_neighbors`
- `graphify_find`
- `graphify_find_seeds`
- `graphify_impact`
- `graphify_imports_exports`
- `graphify_node`
- `graphify_rank_files`
- `graphify_references`
- `graphify_render_subgraph`
- `graphify_tests_for`
- `graphify_trace`

**Ten names have no such prefix:**

- `graph_stats`
- `impact_and_risk`
- `list_repositories`
- `list_workspaces`
- `memories_about`
- `query_graph`
- `recall`
- `remember`
- `set_workspace`
- `shortest_path`

**What the tools serve as a set.** Graphify connects Claude to indexed repositories and to the relationships between pieces of code in them. The listing describes the work Claude can do with that connection: look up symbol definitions, inspect callers and callees, trace paths, and locate files and tests related to a piece of code. A caller is code that invokes a given function, and a callee is code that the function invokes. Claude can also look into the likely impact of a change, and it does so using source locations and evidence from the graph.

Several names echo those activities directly. `graphify_callers` and `graphify_callees` match the inspection of callers and callees, `graphify_trace` matches path tracing, and both `graphify_impact` and `impact_and_risk` contain the word "impact". Two names refer to workspaces (`list_workspaces` and `set_workspace`), and one refers to repositories (`list_repositories`).